An individual who wants Claude in their own copy of Excel begins at Microsoft AppSource, where the relevant listing is titled "Claude for Microsoft 365". Choosing "Get it now" performs the installation. Back in Excel, the person activates the add-in and signs in using a Claude account. Those actions set up Claude for Excel, which is offered on the Pro, Max, Team, and Enterprise plans.